Standard input is one channel for handing a work item's secret to a session's container on a self-hosted Claude Managed Agents server. The sequence has three parts. Pipe the secret, which works for that one session only, to the container's standard input. Have the container write it to a file that only the container's user can read, and do so before the worker starts. Point `ANTHROPIC_WORK_SECRET_FILE` at that file's path.